During a Torts drill, a former nurse now in her second year of law school gets half of one rule, botches a second and blanks on a third. She asks what becomes of each card. The flashcards skill in the law-student plugin of Anthropic's claude-for-legal repository handles them according to her self-assessment, moving cards among four stages called buckets: new, learning, review and mastered.

The half-remembered card, marked `partial`, stays in its bucket and comes back in +1 day. The botched card, marked `wrong`, drops one bucket: review falls to learning, learning falls to new, and a new card stays new. The blank, marked `don't know`, also moves down one bucket. Both the `wrong` and `don't know` cards get a next review of today +4 hours.